**Our senior abstractors don't trust AI tools, and honestly I get it. Did Carta Healthcare run into that kind of skepticism with Lighthouse?**

It did. Anthropic's case study on Carta Healthcare describes an experienced abstractor at a large multi-entity health system that abstracts NSQIP cases, pulling registry answers from patient records. She was skeptical of AI at first and worried it would not meet her expectations. She then met with Carta's product team, shared detailed feedback and worked closely with engineering to refine Lighthouse, Carta's Claude-powered abstraction platform. On complex cases she now uses it as a second set of eyes, catching subtle details like post-op medications. Her own summary: "Lighthouse doesn't replace my judgment, it enhances it."